**How to begin a run of the `custom-connector` skill**

The `custom-connector` skill in the Claude for Manufacturing plugin connects the plugin to plant systems that lack a vendor-supplied MCP server. It instructs Claude to complete three tasks before looking at how a system can be accessed.

**Find the plant setup.** Claude stays in the task's own folder and must never `cd` into the plugin. From there it runs:

```
python3 -I <this skill's folder>/../../shared/scripts/plant_setup.py find
```

It then does the `setup_page_first` step, reads the profile at `profile_path`, and reads any rate at `rates_path`.

**Identify the system (Step 1).** Five details are needed: the vendor, the product, the version, the deployment model, and the person who administers the system inside the customer's organization. A statement such as "We use SAP" falls short, because S/4HANA cloud and ECC on-prem are different problems that sit on different tiers of the skill's access ladder, its ordered list of ways to reach a system. If the name is ambiguous, Claude asks the system's administrator for product, version and hosting, and never infers them from a login URL. The answers narrow the search. They do not by themselves prove that any rung of the ladder works.

**Scope the need (Step 2).** Scope comes ahead of access. The skill calls "Connect our ERP" unbounded and unbuildable, and asks for a single data flow in its place. Its own example is "Pull closed work orders with actual cost, so `quote-build` has real cost history", where `quote-build` is the skill being served by the data. A request of that size is buildable.